Someone holding a 600k-word archive might assume it fits in a million tokens, using the figure of about 750k words that applies to Claude models from before Claude Opus 4.7. That release introduced the current tokenizer, on which a million tokens comes to roughly 555k words, or 2.5M Unicode characters. By this estimate the archive is too large for the 1M-token context window of Claude Opus 5.5.